AI Fluency for Scientists (beta) on Claude Academy ends its lesson 39 exercise by saving the final benchmark decision rule, which says what you will change when a benchmark item passes reliably. In the same course chat where the rule was worked out, the learner tells Claude:

```
Add the final rule to my benchmark skill.
```

The benchmark is then run again when the next model comes out.